# Profile: the institutions that Praxis AI works with

Praxis AI supplies Claude-powered digital twins of professors, virtual teaching assistants delivered through Amazon Bedrock. Anthropic's case study on the company names three partners: Alabama State University, Clemson University and the American Indian Higher Education Consortium (AIHEC).

CEO David James Clarke IV tied these relationships to fairness in access. "We're committed to leveling the education playing field," he said. "By partnering with Historically Black Colleges and Universities (HBCUs), tribal colleges, and community colleges, we can empower historically underserved students."

That aim matches his account of why Praxis built the product. Clarke holds that access to tutoring is clearly linked to student success, and that tutored students finish their degrees sooner and find better jobs. He also pointed out that professors are overextended and that "not every student can afford private tutors." Praxis wanted personalized guidance of the kind a tutor provides to be open to everyone.

Clemson offers a concrete case of an overextended professor. A bioinformatics professor there had 125 students and struggled to get feedback to them on time. The case study reports that after he implemented his digital twin, student engagement soared and average grades went up significantly.

Colleges are not the only market that Praxis is pursuing. At the time of the case study, the company was also developing corporate training solutions in collaboration with Fortune 500 companies.